A wedding planner is choosing a look for the proposal that she shows to couples, and she wonders whether a muted pink and earth-toned style suits her kind of business. She comes across Desert Rose, a theme in the theme-factory skill of Anthropic's anthropics/skills repository on GitHub, which its file describes as soft and sophisticated, with dusty, muted tones.

The file, `skills/theme-factory/themes/desert-rose.md`, ends with a heading called "Best Used For," and under it reads: "Fashion presentations, beauty brands, wedding planning, interior design, boutique businesses." Wedding planning is one of the five uses named, so the theme file's own recommendation covers her work directly. The same list would answer the question for someone presenting a fashion collection, running a beauty brand, doing interior design or operating a boutique business.